The GrowthBook MCP Server, listed in the Claude marketplace as the Growthbook plugin, includes four tools for environments, projects and SDK connections in GrowthBook. Environments and projects each have one get tool, while SDK connections have both a get tool and a create tool:

```
get_environments
get_projects
get_sdk_connections
create_sdk_connection
```